**Comparison: two ways to catch history edits in a Claude Fable 5.1 harness**

An agent harness can alter earlier turns without its authors noticing. On the Claude API, such an edit makes later thinking blocks fail the prefix check, which requires everything before a replayed block to be unchanged. A failure might return a 400 error or might not, so a session without errors does not prove that the history is intact. Two methods help find the edits.

| | Log `input_transformations` | Compare captured requests |
|---|---|---|
| Setup | Set `thinking.block_binding.prefix_mismatch_behavior` to `"drop_block"` | Save the exact requests the harness sends |
| Beta header | `thinking-binding-controls-2026-08-01` is required | The comparison needs none |
| What to run | A session, with `input_transformations` written to a log | A few normal turns |
| What to examine | The logged values | Whether consecutive requests are identical up to the appended turns |

The first method relies on a setting with two values. Under `"drop_block"`, the API discards the thinking blocks that fail the check. Under `"error"`, it rejects the whole request with a 400 error. The logging technique uses `"drop_block"`. Choose `"error"` when the goal is for a failed check to stop the request.

The second method works on your own copies of the traffic. Line up request 4 against request 5, for example. The system prompt, the tool list, and all of request 4's messages should reappear unchanged in request 5, followed only by new turns. Any difference ahead of those new turns is an edit that the harness made.